**Q: We're building a tool that edits assets in the Zoom Contact Center Asset Library. I went looking for an update scope and came up empty. What am I missing?**

Asset Library updates go through the write scope. In the Zoom plugin's granular scopes reference (in Anthropic's knowledge-work-plugins repository), all Asset Library endpoints share one resource, `asset_library`, with three OAuth scopes:

- `contact_center:read:asset_library:admin` lists or gets assets and asset categories.
- `contact_center:write:asset_library:admin` creates, updates or duplicates an asset, and creates or updates an asset category.
- `contact_center:delete:asset_library:admin` deletes an asset or an asset category.

Your editing tool therefore needs the write scope to change an asset, and the read scope to fetch it.